An error, a wait, and a refusal each point to a different dynamic workflow limit on a self-hosted Claude Managed Agents server. A run that ends in an error after requesting over 1,000 agents in total met the default of `workflows.max_agents_per_run`. Agents that wait while 64 others from their run are live met the default of `workflows.max_live_threads_per_run`. A run that the server refuses to start because its session has ten open met `workflows.max_open_runs`, which defaults to `10` and can't be raised.